`claude self-hosted-runner` with `--lock-to-account` starts a Claude Code runner that takes only your own sessions on a self-hosted environment (public beta, Team and Enterprise plans; Claude Code v2.1.224 or later). The flag's value is the email address you use at claude.ai:

```bash
claude self-hosted-runner --environment-secret-file '/etc/claude/environment-secret' --base-dir '<writable-dir>' --lock-to-account '<your-email>'
```

`<writable-dir>` is an absolute path dedicated to the runner. Launched this way, the runner exits once it has served one session, not after each turn. Serving further sessions means starting it again every time it exits.